# Schema notes: joining feed events to plugin records in a warehouse

A data team at a Claude Enterprise organization loads two sources: events from the Compliance API Activity Feed, and plugin, version, and marketplace records from the Plugins API. These notes describe how the tables join.

| Join | Key | Caveat |
| --- | --- | --- |
| Event to plugin, version, or marketplace | The ID in the event | The IDs are the same ones the Plugins API returns. |
| `plugin_installation_preference_updated` to plugin | `name` plus `marketplace_id` | This event does not identify the plugin by `id`. |
| `claude_plugin_security_scan_completed` to version | Not `plugin_version` | That value is not a version ID, and no field of a plugin version corresponds to it. |

**Allow unmatched marketplaces.** An event can name a marketplace that the Plugins API does not list, such as a marketplace of plugins that Anthropic publishes. A strict foreign key would reject that row.

**Build access history from three events.** `plugin_installation_preference_updated` appears when an installation setting (who can use an organization-owned plugin) is set or removed. Shares given or withdrawn in claude.ai arrive as `role_assignment_granted` and `role_assignment_revoked`.

**Label the downloads table as partial.** `claude_plugin_archive_accessed` covers downloads of a member-owned plugin's archive, and a record is not guaranteed. The feed records no other read through the Plugins API.

**Refresh the plugin table with a full list.** The API does not report deletions, so a deleted plugin is simply missing from the next `GET /v1/organizations/plugins` listing. Removals caused by Git synchronization, marketplace deletion, or deletion of a member's account or the organization emit no per-plugin event, so schedule a periodic full re-list.